# How to Archive a Memory Store with curl on the Claude API

These steps archive a memory store (a container for agent memories) through the beta endpoint at `api.anthropic.com`. Archiving can't be undone, so confirm the target first.

**1. Set the store ID.** Put the ID of the store in `MEMORY_STORE_ID`. It fills the `memory_store_id` path parameter, a string that looks like `memstore_...`. The endpoint has no other path parameter.

**2. Set the API key.** The command reads `ANTHROPIC_API_KEY` and sends it as a bearer token.

**3. Send a POST with no body.** The request carries `Content-Length: 0`, the version header `anthropic-version: 2026-10-21` and the beta header `anthropic-beta: agent-memory-2026-07-22`.

```bash
curl https://api.anthropic.com/v1/memory_stores/$MEMORY_STORE_ID/archive \
    -X POST \
    -H 'Content-Length: 0' \
    -H 'anthropic-version: 2026-10-21' \
    -H 'anthropic-beta: agent-memory-2026-07-22' \
    -H "Authorization: Bearer $ANTHROPIC_API_KEY"
```

**4. Read the response.** The endpoint returns a `BetaManagedAgentsMemoryStore` object. A sample 200 response, with placeholder values, looks like this:

```json
{
  "id": "id",
  "archived_at": "2019-12-27T18:11:19.117Z",
  "created_at": "2019-12-27T18:11:19.117Z",
  "description": "description",
  "metadata": {
    "foo": "string"
  },
  "name": "name",
  "type": "memory_store",
  "updated_at": "2019-12-27T18:11:19.117Z"
}
```

The sample has eight fields. Three of them hold timestamps: `archived_at`, `created_at` and `updated_at`. The `type` field is set to `"memory_store"`, and `metadata` holds key-value pairs with string values. The remaining fields are `id`, `name` and `description`, which show which store the call acted on.